**Interactive charts and forms in Claude Desktop replies (Claude for Government)**

Interactive charts, diagrams, and question forms can appear directly in Claude's replies, with no prompt for permission beforehand. They execute locally on the member's computer and may contain links. Network access is absent by default, and the widest possible reach is cdnjs, jsDelivr, unpkg, esm.sh, and Google Fonts. Each of those works only when permitted by **Allowed network hosts**, the hostname list for tools. Claude for Government administrators enable this in Claude Desktop 19.9903.0 or later with **Inline visualizations**, which defaults to off.